**Sending a prompt to a live background session and opening it**

You can hand a still-running Claude Code background session its next turn and then attach to it in your current terminal with one shell command (v2.1.285 and later). Claude Code delivers the prompt, then runs `claude attach` instead of loading the transcript. Adding `-p` at a terminal does not make the run non-interactive, because it attaches as well. The flag is `--resume`, given the session and a prompt:

```bash
claude --resume <session> "check the tests too"
claude -p --resume <session> "prompt"
```